**Fetching the next batch of an environment's work items**

When one response does not cover all the work items you want from an environment, continue with a cursor. Read the cursor from the last response and send it back unchanged on the following request, since it is opaque. In the beta List Work Items endpoint of the Claude API, the cursor arrives in the `next_page` response field, typed as string or null, and goes out in the optional `page` query string parameter:

```
GET /v1/environments/{environment_id}/work?page=<cursor from previous response>
```